Before adding a new analytics tool for his team, an agency operations lead named Marcus has two questions. What does it do with a client's Instagram data, and where does it get that data from?

For the Instagram Insights – Automations.app plugin in the Claude marketplace, the listing answers both in one line: "Nine read-only skills for reporting and experiments from authorized exports or data already available in your host." So the plugin is made of nine skills, and all nine are read-only. Their purpose is reporting and experiments. Their input comes from one of two places: Instagram Insights exports that are authorized, or data that Marcus's host already has available.

In practice, his team needs one of those two inputs in place. The skills that then use it include instagram-insights-audit for account analytics and instagram-content-experiments for planning experiments.